**Q: My understanding is that I can teach Claude to always file the same supplier under one category in QuickBooks, but that I have to sign off on that first. Correct?**

A: Correct on both counts. The QuickBooks in Claude plugin, which Anthropic built in partnership with Intuit and launched on December 8, 2026, can be taught how your business works through rules. When a vendor always goes in the same category, you tell Claude to remember that as a rule. You approve each rule before it is used, so a rule for your supplier takes effect only after your sign-off. This matches how the plugin treats changes to your books: you review and approve them before they are saved.